`agent.version` travels with `agent.id` in the longer of two Python forms for naming a session's agent in Claude Managed Agents. Both attributes belong to the reusable, versioned object that `client.beta.agents.create` returns. The shorter form leaves the version out and passes the ID directly. Either can be given to `client.beta.sessions.create`:

```python
# ID plus version
agent={"type": "agent", "id": agent.id, "version": agent.version}

# ID alone
agent=agent.id
```